**I broke out of the tool runner loop on a resumed turn, yet tools ran that I never saw in the yielded message. Bug?**

That is expected on message threads (beta) in the Anthropic TypeScript SDK. A tool runner that resumes a turn (with `resumption` enabled and the `resumption-2026-10-08` beta) also runs the turn's earlier tool calls. Those calls are not in the message it yields, and they run even after a `break`. The exception is calls that were in the `deferredToolCalls` of an earlier runner on the same thread, as happens with `runToolsEagerly`.

To choose which calls run, skip the runner for this step. Finish the turn with `thread.send()`, then find the turn's tool calls in `thread.messages` and answer them yourself.